**Q: I've installed the corporate-legal plugin from claude-for-legal. What do I run first? I'm also assuming my setup won't be wiped when the plugin updates.**

That assumption holds: your configuration survives plugin updates. The first run of Anthropic's Corporate Counsel Plugin is the cold-start interview:

```
/corporate-legal:cold-start-interview
```

It walks you through module selection, where you pick among the plugin's practice areas, and then runs a short targeted interview for each area you activated. From your answers it writes a modular practice profile that holds only the relevant sections. The profile is stored at `~/.claude/plugins/config/claude-for-legal/corporate-legal/CLAUDE.md`, and the configuration at that path is what persists across updates.